A university lab manager lets graduate students launch literature searches with an agent and wants no single run to spend much beyond twenty-five dollars.

Claude Managed Agents offers a session budget, an optional per-session spend cap that can be set only at session create:

```json
"budget": {"type":"limit","max_list_cost":{"amount":"2500","currency":"USD"}}
```

The `amount` is whole US cents written as a string, so `"2500"` means $25.00, and `USD` is the only accepted currency. Writing `"25"` would mean twenty-five cents.

Two details shape what the cap means. It is priced at public list cost, covering tokens, web searches and running time, not at a contracted price. It is also checked between model requests, so spending can overshoot by the request in flight. The manager should expect a total that may land slightly above $25.00.